**Q: With the pr-check example from claude-code-setup, I assume I have to paste the diff in myself. Correct?**

No, the skill fetches it. The `pr-check` example in the claude-code-setup plugin's skills reference uses dynamic context injection, a Claude Code feature that replaces a marked command with its output before Claude sees the skill. One command supplies the diff and another supplies the description:

```yaml
---
name: pr-check
description: Review PR against project checklist
disable-model-invocation: true
context: fork
---

## PR Context
- Diff: !`gh pr diff`
- Description: !`gh pr view`

Review against [checklist.md](checklist.md).

For each item, mark ✅ or ❌ with explanation.
```

The project-specific `checklist.md` sits beside SKILL.md in the skill's folder. The setting `context: fork` runs the review in an isolated subagent, and `disable-model-invocation: true` lets only the user invoke it.